The grader, the part of an eval that scores a Claude app's outputs, is the first suspect when a case fails in every round of a search. Audit it before believing the persistent failure and before writing more prompt content aimed at that case. Grading can distort the size of wins as well: in one measured case, re-grading shrank a claimed +9-point win to +3.